**Why `eventId` cannot identify an MCP webhook message**

An event's `eventId` comes from the upstream system, may contain characters that are unsafe in an HTTP header, and is shared by every subscription that the event matches. SEP-3415 (the MCP Events extension, created 2026-10-05) therefore forbids deriving the delivery identifier from it. The server creates a separate high-entropy value, limited to ASCII letters, digits, `_` and `-`, for each event on each subscription and for each control envelope, where it looks like `msg_<type>_<random>`. Retries of a message repeat the same value, which travels in the `webhook-id` header.